A telemetry destination in the Claude API (beta) can stop receiving traces without having its configuration wiped. A telemetry destination is the registered OTLP/HTTP endpoint to which the API sends a workspace's OpenTelemetry spans. With traces switched off, the rest of what was set on it stays in place. The switch that records this is the boolean `enabled` inside the `traces` object of `BetaTelemetryDestination`: true means traces arrive, and false means they don't.